**I've got EF Core data that has to appear as a table in a Blazor Server app. Which skill in the DevExpress Blazor Components plugin applies?**

The one you want is `devexpress-blazor-grid`. This skill, included in the DevExpress Blazor Components plugin in the Claude marketplace, builds and configures the DevExpress Blazor Grid (`DxGrid`), described in the listing as a full-featured data grid for Blazor Server, WebAssembly and Hybrid apps. It is used when binding tabular data, and EF Core is among the named sources, together with `IEnumerable` and `IQueryable`.